A teacher who codes on the side, Ingrid, has a list of science questions for Claude to answer in bulk. She knows how to write a single request with a model and a user message, but she can't tell how to package many of them for one submission.

The Message Batches API, which processes many Messages requests asynchronously, takes a list of such requests. In the Claude Cookbook's batch processing tutorial (October 8, 2024), written in Python, each request is a dictionary with two keys. `custom_id` is a string that labels the request. `params` holds the Messages parameters `model`, `max_tokens` and `messages`.

```python
question = "Why do leaves change color in autumn?"

request = {
    "custom_id": "question-0",
    "params": {
        "model": "claude-sonnet-5-5",
        "max_tokens": 1024,
        "messages": [{"role": "user", "content": question}],
    },
}
```

Ingrid writes one such dictionary per question, keeping the model settings inside `params` and the label outside it.